The CloudBees Unify MCP Server is a connector listed on the Claude marketplace. It links AI agents to CloudBees Unify, a DevSecOps platform for building, releasing and securing software. The marketplace listing sums up its scope in four areas: feature flags, CI/CD, release orchestration and security. An "Add to Claude" link appears on the listing page.